**Q: I've built editing agents before and I'm used to patching by line number or diff. What does Claude's text editor tool send when it wants to swap existing text for something else?**

It sends two strings. The `str_replace` command of the text editor tool (`str_replace_based_edit_tool`) on the Claude API is the mechanism for precise edits, and it identifies the target by its text. The four parameters are `command` (always `str_replace`), `path` (the file to modify), `old_str` (the text being replaced) and `new_str` (what goes in its place).

The rule to implement is exact matching: `old_str` must match the file's text exactly, whitespace and indentation included. A line indented with four spaces is not matched by an `old_str` that has a tab in that position. Your application performs the replacement and returns the result to Claude.